**Q: I'm reconciling our past bills. I always assumed the old Claude Science desktop app needed its own separate seat and had its own way of counting usage. Is that right?**

No, that assumption is mistaken on both points. The standalone Claude Science desktop app used the same seat as the rest of claude.ai, so a member's existing claude.ai seat was the one that covered it. Its usage also counted the same way as Claude Code and Cowork usage.

These rules describe the standalone desktop app, which has since closed. Claude Science has moved into Claude and is now available to turn on there, and anyone who used the old app can add their work to Claude at claude.ai/move-claude-science.